A developer adding telephony to a Zoom integration has one more set of limits to account for, because the Phone API is rate limited separately. The place to read about those limits is the Rate Limiting Strategy document, after looking up endpoints in the Phone Reference. That reading path for Zoom Phone is laid out in `build-zoom-rest-api-app`, the REST API skill of the partner-built Zoom plugin in `anthropics/knowledge-work-plugins`.